While writing a tutorial about captioning thousands of museum objects overnight, a developer drafts the sentence "Nothing is kept after the job runs." She wrote it from memory and decides to check it before publishing.

The sentence is wrong for the tool her tutorial uses. The Message Batches API, served at `/v1/messages/batches`, is not eligible for zero data retention (ZDR). The reason lies in how it works: requests are processed asynchronously, which requires storage, and the data has 29-day retention. An accurate line would say that batch processing stores request and response data for up to 29 days after the batch is created.

She can add one practical note for readers. A batch that has finished processing can be removed with `DELETE /v1/messages/batches/{batch_id}`, and a batch in progress has to be canceled first. The ZDR status is still "Not eligible."